Every week or so, Daniel, who set Claude up for his nonprofit's Slack, finds a note from Claude listing channels where it could be added. His colleagues don't get these notes. He wonders how Claude knows about channels it has never been in, and he would like the notes to end.

These are the weekly suggestion messages of the Claude app for Claude Tag. About once a week, Claude sends a direct message to the person who connected the workspace, suggesting public channels to add it to. Claude picks them from public channel names, topics and purposes, and from public-channel search. It doesn't join a channel to evaluate it. Selecting a channel in the message adds Claude there. Daniel can stop the suggestions from any of those messages.